A travel startup is choosing a cloud for an itinerary builder that will run in Managed Agents. One requirement is being able to turn token spending down for weekend trips and up for complicated multi-city routes.

The effort parameter provides that trade between thoroughness and token use. In Managed Agents it is set as `effort` on the agent's model object, or in a session's model override.

Beyond the Claude API, three platforms list effort as available in Managed Agents: Amazon Bedrock, Claude Platform on AWS and Claude Models on Google Cloud (Anthropic managed). The others list it only for the Messages API, where it is set as `output_config.effort`. Those are Amazon Bedrock (bedrock-runtime), Claude Models on Google Cloud (Google managed), Microsoft Foundry (hosted on Anthropic) and Microsoft Foundry (hosted on Azure). After picking among the first three, the startup should confirm its model, since lists vary by platform.